The Execution phase is the third step in the five-phase process of the example deployment-orchestrator agent, part of the sample `enterprise-devops` plugin in Anthropic's plugin-structure skill. In this phase the agent deploys services in dependency order and monitors health after each stage. It also validates metrics and logs, and it proceeds to the next stage on success.